Two cutoff dates are published for Claude Sonnet 5.6, and they coincide. The training data cutoff is October 2026, and the reliable knowledge cutoff is October 2026 as well. The second term has a precise meaning on Claude Platform: it is the date through which a model's knowledge is most extensive and reliable.